**What do I need installed to start hacking on k12-teacher-skills?**

The project's CONTRIBUTING.md lists the prerequisites for anthropics/k12-teacher-skills as "None." Development setup for this repository, which contains the source code and evaluation framework for the agent skills included with Claude for Teachers, is a single step, cloning it from GitHub:

```
git clone https://github.com/anthropics/k12-teacher-skills
```

That command is the whole documented setup. With the clone in place you can begin making changes, and the way to test a skill or your edits to it is to load them into Claude.